Routes, middleware, controllers and models can be drawn together as an interactive diagram, an example topic called API architecture. Components, hooks, context and state form a different example, the React component tree. Both topics come from `code-map.md`, the code-map template of the playground skill in Anthropic's Playground plugin, which covers SVG architecture diagrams with click-to-comment feedback.